**Q: Our proposed MCP working group got sponsored. What comes next, and who picks the first members?**

Two things follow sponsorship of a new working group in the Model Context Protocol (MCP) project. The proposers submit a charter for the group, and the WG Lead, the working group's operational leader, approves the initial member list. The charter names the group's Discord channel. It also contains an Authority and Decision Rights table, which records the decisions the group takes at each level and is approved along with the charter. A charter cannot override the operating rules that apply to all MCP groups. Any later change to it is proposed by a Lead, a Facilitator or a Core Maintainer and approved by Core Maintainers.